After each match, a football club's analytics tool finds two items on its Model Context Protocol (MCP) server: the coach's written notes and a JSON export of player statistics. The notes need a summary from Claude right away, while the export should be uploaded as a file.

Each job has a helper in the Anthropic TypeScript SDK, under the beta path `@anthropic-ai/sdk/helpers/beta/mcp`. Both take a resource read with `readResource({ uri })` on a connected MCP client. `mcpResourceToContent()` puts it in a message's `content` array, where it can sit beside a text block. `mcpResourceToFile()` prepares it for `anthropic.files.upload()`.

```typescript
const notes = await mcpClient.readResource({ uri: "file:///match/notes.txt" });
await anthropic.beta.messages.create({
  model: "claude-opus-5-6",
  max_tokens: 1024,
  messages: [
    {
      role: "user",
      content: [mcpResourceToContent(notes), { type: "text", text: "Summarize these notes" }]
    }
  ]
});

const stats = await mcpClient.readResource({ uri: "file:///match/stats.json" });
await anthropic.files.upload({ file: mcpResourceToFile(stats) });
```

`mcpResourceToContent()` throws `UnsupportedMCPValueError` on an unsupported MIME type; `mcpResourceToFile()` accepts any.